Going from a detected bug all the way to a pull request that is ready to merge was the capability Sentry wanted for Seer, its AI debugging agent. The software monitoring company built that end-to-end automation, and it avoided writing its own agent runtime from the ground up. The infrastructure came from Claude Managed Agents, Anthropic's composable APIs for cloud-hosted agents.